When one Claude Managed Agents (beta) agent hands work to others, only two geo arrangements are allowed: everyone pins an identical inference geo, or nobody pins one. For instance, an agent whose `model` sets `inference_geo` to `"global"` needs each agent it lists to set `"global"` too, and an unpinned agent needs unpinned companions. The agents bound by this requirement are those named in the `multiagent` block, specifically in the `predefined_agents` list under `subagents` and the `predefined_agents` list under `workflows`.